An engineering manager, Oluwaseun, wants one API rule enforced while Claude writes code, right after each edit, and again at review. His draft plan has three separate checkers to write and maintain.

Claude Academy's `secure-api-review` example for Claude Code uses a single script, `scripts/check-endpoints.sh`, in all three places. Rule 4 of the example says that fields tagged pii must never appear in logs or error messages, and the script fails when such a field reaches a log call or a raised error.

The skill, a folder with a `SKILL.md` of instructions, tells Claude to run the script and include its output in the summary. That control is only advisory. The hook, `.claude/hooks/api-policy.sh`, runs the same script after each edit to an endpoint file. A required check on every pull request runs it once more and catches anything that reached the branch another way:

```yaml
- run: scripts/check-endpoints.sh claims-api/routes/*.py
```